**Claude Console and Admin API paths to an EFS bucket on Google Cloud**

The Claude Console and the Admin API each offer a way to create a Google Cloud Storage bucket for Enterprise Frontier Safeguards (EFS), which is in beta. In the Console, you download a Terraform file, apply it, and test the result. With the Admin API there are four moves: register the bucket through the API, download the Terraform file from the Claude Console, apply it, and activate the bucket through the API. Both paths get the Terraform file from the Console.